# Author's checklist: adding a slow tool to an async tools agent

You're adding `run_job`, a custom tool that starts a minutes-long job on another system, to a Python agent on the Claude Messages API. With async tools, the first `tool_result` may say `"status": "running"`, and the final one follows later. Work through these items, modelled on Anthropic's Python example.

**Before the work starts**
- Check the input. Bad input gets a final `"status": "failed"` result immediately, and nothing is submitted.
- If the tool is risky, compare its approval and its values with your own records now.
- Only after both checks, submit the work in the background and return the running result.

```python
job = tool_input.get("job")
if not isinstance(job, str):
    return {"type": "tool_result", "tool_use_id": tool_use_id, "content": "Missing input: job", "status": "failed"}
running[tool_use_id] = executor.submit(run_job, job)
return {"type": "tool_result", "tool_use_id": tool_use_id, "content": f"Started job {job}. It is still running.", "status": "running"}
```

Here `executor` is a thread pool and `running` is a dict of futures.

**If starting goes wrong**
- Surround the code that produces the first result of each call other than `wait` with `try`/`except`. Report the exception's type and message in a failed result. If the error left the loop, Claude's response and any late results collected so far would be lost.
- Answer a name that you don't recognize with a failed result such as "Unknown tool: {name}".

**When output comes back**
- Treat it as untrusted text. State its origin and escape the angle brackets, including in an error message that quotes it.
- Repeat the job's name, which can help Claude tell calls apart.

```python
return f"Output of job {job}:\n" + output.replace("<", "&lt;").replace(">", "&gt;")
```